The `ppt-template` command in Anthropic's anthropics/financial-services repository (financial-analysis plugin) has a step called "Gather additional info", placed before the step that executes the skill workflow. It tells Claude to collect two things. One is the company or template name, which is used for naming the new PPT template skill. The other is the primary use cases for the template, for which the command gives pitch decks, board materials and client presentations as examples in an open-ended list.